Two ways exist to learn how many tokens Claude's computer use tool adds to a particular request, and they differ in timing and precision. Before sending, a developer can get an estimate; after the call, the exact count is available. This is helpful because the overhead for `computer_toolset_20260801` differs between Claude Sonnet 5 and other supported models. The advance estimate comes from the token counting endpoint, and the exact number appears in the response `usage`.